`create_message_with_fast_fallback` wraps a Claude Messages API call in the Anthropic Python SDK and recurses on failure. A rate limit error on a fast mode request removes `speed` and tries again; otherwise it is raised. Status errors below 500 are raised at once. Remaining status errors and connection errors are retried while `max_attempts > 1`.

```python
def create_message_with_fast_fallback(max_retries=0, max_attempts=3, **params):
    try:
        return client.with_options(max_retries=max_retries).messages.create(**params)
    except anthropic.RateLimitError:
        if params.get("speed") == "fast":
            del params["speed"]
            return create_message_with_fast_fallback(max_retries=max_retries, **params)
        raise
    except (
        anthropic.APIStatusError,
        anthropic.APIConnectionError,
    ) as error:
        if isinstance(error, anthropic.APIStatusError) and error.status_code < 500:
            raise
        if max_attempts > 1:
            return create_message_with_fast_fallback(
                max_retries=max_retries, max_attempts=max_attempts - 1, **params
            )
        raise
```